To satisfy the Qt5 dependency of a Zoom Video SDK project on Linux, a developer skips the system Qt5 packages and uses the copies bundled with the SDK. The files come from `qt_libs/Qt/lib/` in the SDK samples and go into the project's `lib/zoom_video_sdk` directory. Every Qt5 library then gets a symlink without the `.5` suffix, for example:

```bash
ln -sf libQt5Core.so.5 libQt5Core.so
```

The instruction, including the warning "do NOT install system Qt5", comes from the `video-sdk/linux` skill of the Zoom plugin for Claude.